**400 from rbac_roles: how do I find out which error it is?**

I handle Claude API failures by status code, but a 400 from `GET /v1/organizations/rbac_roles` tells me little. Is there something more specific?

**Answer:** Read `error.details.error_code` in the response body. The List RBAC Roles endpoint, in the beta organization API, has two error codes of its own, and both arrive with HTTP status 400:

- `organization_type_not_supported`
- `parent_organization_required`

Since they share a status, the code value is what separates them. Keep your broader handling in place too, because the endpoint can also return the Claude API's general HTTP errors. While debugging, remember that the RBAC Roles API is available to Claude Enterprise organizations only.